x-insights is one of the skills in the X Content Intelligence plugin, which is listed in the Claude marketplace. Its job is to scrape and analyze X (Twitter) content for insights. The skill's description names example requests that call for it, including "scrape X", "analyze tweets", "scan my X feed", "get X insights" and "what's trending on X".